Not every approval error on a customer-owned bucket means approval is missing. A 503 from the Admin API's External Storage attach request (Enterprise Frontier Safeguards beta) can simply mean the approval was impossible to verify just then. The request made no changes. Pause for the seconds given in the `Retry-After` header and repeat it as is. Register and activate can fail this way too, or with `grant_required`, and there the message is about the organization instead of a workspace. The value in `error.details.error_code` for this temporary failure is `authorization_check_unavailable`.